**Sharing a member-built skill with the whole Claude organization**

A member of a Claude Team or Enterprise organization who has built a useful skill or plugin can submit it to the organization library so that all colleagues can use it. Whether the submission needs approval ("Requires review"), goes through directly ("Open"), or isn't offered at all ("Off") depends on the "Publishing" setting, found under the "Policy" tab in Organization settings > Plugins & skills.